To learn what share of a batch job's input came from Claude's prompt cache, divide cache-read tokens by the sum of uncached input, cache-read and cache-creation tokens, then multiply by 100. The denominator needs a check against zero. With the Anthropic Python SDK, the three figures come from the `usage` object of every Messages response and have to be accumulated across calls:

```python
with self.token_lock:
    self.token_counts["input"] += usage.input_tokens
    self.token_counts["cache_read"] += usage.cache_read_input_tokens
    self.token_counts["cache_creation"] += usage.cache_creation_input_tokens
```

This bookkeeping belongs to `ContextualVectorDB`, the ingestion class in the Claude Cookbook's contextual retrieval guide of September 13, 2024, which prints the result as `savings_percentage`.